Coming from 0.17.0 or an older release, a self-hosted Claude Managed Agents migration or server fails if its connection strings lead to different databases, or if the migration is routed through a transaction-mode pooler. To fix the mismatch, aim `store.control_database_url` and `store.listen_database_url`, where set, at the database that `store.database_url` uses. To fix the routing, give the migration a direct connection: Docker Compose takes it in `store.migrate_database_url`, and the Kubernetes server values file takes it in `migrate.database.url`.